Anthropic normally has no contact with protected health information (PHI) that users upload to Claude Desktop on third-party (3P), the mode that runs Claude Desktop on a customer-configured inference provider, when that provider is Google Cloud's Agent Platform. An organization can change this for a particular Claude model. After the change, Anthropic can access what users prompt that model with and what the model answers. The option responsible is called data sharing, and the organization enables it for a model on Google Cloud's Agent Platform.